**Q: Cowork is mid-reconciliation. Where do I see which files it's reading and what it has made so far?**

Look at the sidebar in Claude Cowork, which has two panels for tracking progress. The **Outputs** panel lists the files Claude creates, such as a journal entries spreadsheet, as they are generated. The **Context** panel shows which source files Claude is referencing, so during a bank reconciliation you can check there to see whether it is drawing on your statement export and your chart of accounts. In short, Context covers what Claude is working from, and Outputs covers what Claude has produced.